**Making sure an MCP server starts where Claude Code runs it**

An MCP server's start command can succeed in one folder and fail in another. Claude Code runs the saved command in each project where the server is set up, so it must work in all of those places. A full path to the server's file suits user scope (all your projects). A relative path suits project scope (shared through the repository), provided teammates start `claude` in the repository's root folder. Adding a server saves the command without running it, so confirm that the server connects by running `claude mcp list`.